**Q: If I copy the `ChatManager` example class from the Zoom plugin for Claude's Video SDK web chat guide, do I get a finished chat UI?**

You get the wiring, but the display is yours to write. Its `init()` gets the chat client, registers listeners for `chat-on-message`, `chat-privilege-change`, `chat-file-upload-progress` and `chat-file-download-progress`, and loads earlier messages with `getHistory()`.

```javascript
init() {
  this.chatClient = this.client.getChatClient();
  this.setupEventListeners();
  this.loadHistory();
}
```

The handlers `onMessageReceived`, `onPrivilegeChange`, `onUploadProgress` and `onDownloadProgress` log their arguments to the console and are meant to be overridden by your app. `renderMessages` is left empty apart from the comment "Implement your UI rendering". To start it, write `const chatManager = new ChatManager(client);` and then `chatManager.init();`.